**Case study: choosing effort for two agents in Claude Managed Agents**

A data team built two agents on Claude Managed Agents, on the Claude API. One labels incoming tickets with a category. The other works through multistep coding changes in a repository. Both needed a decision on effort, the setting that determines how many tokens Claude spends on a response.

Model choice came first. On the Claude API, Managed Agents offers effort for the same 19 models as the Messages API: Claude Opus 5.6, 5.5, 5, 4.8, 4.7, 4.6 and 4.5; Claude Sonnet 5.6, 5.5, 5 and 4.6; Claude Haiku 5.5; Claude Fable 5.2, 5.1 and 5; and Claude Mythos 5.2, 5.1, 5 and Mythos Preview. The team picked Claude Sonnet 5.5 for both agents.

One engineer proposed leaving effort unset, as the Messages API prototype had done. The team rejected this. Effort is always on in Managed Agents, so some level applies regardless, and for some models the fallback differs from the Messages API default. Defaults also differ from one model to another, and the best starting point depends on model and workload, which argues for an explicit value.

They set `effort` on each agent's model object. The ticket labeler started at `low`, which suits simple or speed-sensitive work and can reduce latency and cost significantly. The coding agent started at `medium`, the suggested level for well-specified agentic coding on Claude Sonnet 5.5. For harder or longer jobs, they planned to start sessions with `high` in the session's model override, the second place where Managed Agents accepts effort.

Since the impact of a level varies by task type, both agents were evaluated on the team's own tickets and code changes before deployment.